**Q: We use Claude Platform on AWS. Can we use Managed Agents vaults there, and is it true that everything in Managed Agents falls under zero data retention?**

Vaults, which hold per-user credentials for third-party services, are available there in beta. The same beta status applies on the Claude API and on Claude Models on Google Cloud (Anthropic managed). The beta header is `managed-agents-2026-04-01`.

The second claim is wrong. The feature is not eligible for zero data retention (ZDR), with a single exception: self-hosted Managed Agents under Legacy ZDR. Sessions are stateful resources, and their transcripts persist until you delete them.